**Who a Claude Code feature reaches, by level**

To keep a Claude Code customization to yourself, set it up at the personal level, where it affects nobody else. To share it with teammates, put it in the repository, which makes it a project feature. Anything supplied by your administrators is an organization feature. No single rule settles what happens when one feature is defined at two of these levels, for instance a `deploy` skill saved both personally and in the project; the answer varies with the kind of feature involved.